**Where's the folder picker on a Claude Tag connector? I only want Claude to see part of our wiki.**

You won't find one. A connector in Claude Tag, which gives Claude its own credential so it can act in one of your tools from Slack channels, has no setting for which pages, folders, or projects Claude can reach inside that tool. Whatever the connected account can open, Claude can open too. If that account can read your entire wiki, so can Claude. The way to confine Claude to a subset is to narrow the account itself inside the tool, for example by granting the dedicated service account read access to only the wiki spaces or pages you want Claude to use.